**Create a Message (`POST /v1/messages`)**

Create a Message is an endpoint in the beta Messages API reference of the Claude platform. It is called with the HTTP method `POST` at the path `/v1/messages`:

```
POST /v1/messages
```

The caller sends a structured list of input messages. Those messages can hold text content, image content, or both. The model then generates the next message in the conversation.